One Linux server runs everything at a small print shop, while the shop's parent company operates a Kubernetes cluster. A developer building a job-quoting assistant has set up the private link in the Claude Console, sees no traffic, and needs to know what to install and where.

Creating an MCP tunnel, a research-preview feature of Claude Platform, only makes it exist in the Console. Traffic starts once the tunnel stack, the software deployed inside the customer's network, is running and has dialed in with the tunnel token. A registered CA certificate is also required.

The stack has two deployment routes. Docker Compose runs it on a single host, which suits the shop's server. Helm runs it on a Kubernetes cluster, which suits the parent company. Either route supports both the programmatic-access flow, based on Workload Identity Federation, and the manual flow.